Search results, a stable feature of the Claude Messages API, let an application hand Claude its own documents as `search_result` content blocks so that answers can cite them. A block can be placed directly in a user message, or a custom tool can return it inside a `tool_result`, and one conversation may use both routes. With citations enabled, a model such as `claude-opus-5-6` cites whichever kind of result supports its answer. Managed Agents is narrower: it accepts `search_result` blocks only in tool results, and its `agent.message` events don't include citations.